A product designer has two requests on his desk. A furniture retailer wants shoppers to browse a searchable fabric picker inside the chat, backed by its cloud service. A photo studio wants visual previews in chat while Claude drives an editing program installed on the desktop.

Both point to an MCP app, which Anthropic's `build-mcp-server` skill describes as a Model Context Protocol server with interactive widgets rendered in chat. The skill's decision matrix splits the cases by where the server runs. A SaaS API with rich forms or pickers gets a remote MCP app. A local desktop app with in-chat UI gets an MCP app packaged as MCPB, a local server bundled with its runtime.

One tool per action is the pattern in both rows; the skill notes that each widget binds naturally to one tool.